An analyst at a grocery chain, Femi, tried a Claude feature in the autumn for asking quick questions about the company's data. Writing a guide for new colleagues in mid-November, he notices it now goes by a different name and wants to explain why.

The feature was Claude Dashboards. It launched in beta in October, enabling teams to ask quick questions of their company's data in tools like Amazon Redshift, BigQuery, and ClickHouse. On November 10, 2026, it became generally available and Anthropic renamed it Claude Data.

Anthropic explained the change this way: "We changed the name because the way companies use their data is broader than dashboards, and the product now covers how they work more broadly." Femi's guide should use the name Claude Data and note that two of its features, certified queries and live sharing, were in beta at that launch.